# Decision guide: choosing a shape for an MCP server

The `build-mcp-server` skill in Anthropic's mcp-server-dev plugin opens with Phase 1, five questions for anyone planning a Model Context Protocol (MCP) server:

1. What does it connect to?
2. Who will use it?
3. How many distinct actions does it expose?
4. Does a tool need mid-call user input or rich display?
5. What auth does the upstream service use?

This guide covers the first three. Local stdio means a script launched on the user's machine, MCPB means a local server bundled with its runtime, and an MCP app adds interactive UI widgets rendered in chat.

**What it connects to**

| Target | Likely direction |
|---|---|
| Cloud API (SaaS, REST, GraphQL) | Remote HTTP server |
| Local process, filesystem or desktop app | MCPB or local stdio |
| Hardware, OS-level APIs or user-specific state | MCPB |
| Nothing external, only logic or computation | Either, defaulting to remote |

**Who uses it**

When only the developer or their team will run the server on their own machines, local stdio is acceptable, and it is the easiest to prototype. For anyone who installs it, remote HTTP is strongly preferred, and MCPB is the alternative if the server must be local. Claude desktop users who want UI widgets point to an MCP app, which can be remote or MCPB.

**How many actions**

The count settles the tool-design pattern. With fewer than about 15 actions, each action gets its own tool. With dozens to hundreds, as when a large API surface is being wrapped, the skill selects the search + execute pattern.